After every merge, a film-subtitle localization shop wants its pipeline to roll out Claude infrastructure changes with nobody signing in. The Anthropic Terraform provider handles this on the Claude API through Workload Identity Federation.

The groundwork comes first: a service account, a federation issuer, and a federation rule have to exist. The job itself then does three things:

1. It writes the workload's identity token to a file. The guide for the identity provider shows where that token comes from.
2. It supplies a federation profile, saved as `configs/<name>.json` in the configuration directory, for example `configs/subtitles-ci.json`.
3. It sets `ANTHROPIC_PROFILE` to the same name, here `subtitles-ci`.

Any exported `ANTHROPIC_API_KEY` or `ANTHROPIC_AUTH_TOKEN` should be removed from the job. Unless the provider block sets `profile`, such a variable beats the profile without a warning.